The Datadog connector for Claude Tag gives Claude the ability to query Datadog metrics, logs, and monitors during debugging. It works in any channel where the connector is on. Claude connects to Datadog with a credential of its own, not with the credential of a person in the channel. That credential is an API key created under a service account in Datadog, along with an Application key under the same service account.